# How mcpdo commands find the daemon's token by default

Every `mcpdo` command you run under one user account can authenticate to the same daemon without your copying a credential around. The command that first spawns `mcpdod` creates a random 256-bit token and hands it over through the environment, and the daemon writes it to `mcpdod.token` in its directory. With mode `0600`, that file's permissions decide who is trusted, which is the same same-user boundary the socket has. MCP Inspector v2 calls this default arrangement shared mode.